**I've reviewed what Claude API version `2026-10-21` changes, so bumping the Python SDK to 2.0.0 should hold no other surprises. It's still MIT, right?**

Both assumptions need correcting. The new client releases have breaking changes of their own that don't depend on the API version, so reviewing the API version alone is not enough. They are also licensed under Apache 2.0 instead of the MIT License.

This holds for every release that sends `2026-10-21` by default: Python SDK 2.0.0, TypeScript SDK 1.0.0, C# SDK 13.0.0, Go SDK 2.0.0, Java SDK 3.0.0, PHP SDK 1.0.0, Ruby SDK 2.0.0, and `ant` CLI 2.0.0. Read "SDK and CLI changes" in Anthropic's documentation before upgrading, and update any license records you keep.